**A Claude Tag domain entry that can be read but not changed**

Some allow or block rules in a Claude Tag Bundle can be fetched normally yet reject both `POST /domains/{domain_id}` and `DELETE /domains/{domain_id}`. The Boolean `read_only` in the response identifies them in advance: when its value is `true`, a cleanup or sync script should skip the entry. Attempting either change through the beta Claude Tag API, offered only to Claude Enterprise organizations, produces a `400` response carrying the code `domain_read_only`.